Six components make a DMCA takedown notice complete, and none may be missing. Two are statements: one of good-faith belief, and one of accuracy and authority sworn under penalty of perjury. Two identify things: the copyrighted work (title, description, any registration number) and the infringing material along with where it can be found. The remaining two are the complaining party's or agent's address, phone and email, and a signature, physical or electronic, from the rights holder or authorized agent. This checklist of §512(c)(3)(A) elements belongs to the ip-legal takedown skill in Anthropic's claude-for-legal repository.